If a skill committed to a GitHub repository never shows up in a Claude Managed Agents session, check where its file sits. Grouping skills into category folders, as in `.claude/skills/tools/code-review/SKILL.md`, nests them too deeply to be found. Putting `SKILL.md` straight into `.claude/skills` fails because no skill directory exists, and a `skills/` folder outside `.claude` is missed as well. Discovery succeeds for one directory per skill, a single level down from the root's skills folder: `.claude/skills/<skill-name>/`.